The k12-check-for-understanding skill, from Anthropic's repository anthropics/k12-teacher-skills, warns about answer choices that are whole statements, such as "No, because…". Several of them can carry the correct verdict and differ only in their justification, a design that works only when the stem (the question text) asks to be judged on the reasoning. The skill also flags precision: a choice correct to the nearest whole unit is defensible against a key, the intended answer, that is correct to the tenth, unless the stem fixes the precision.